Anyone who uses a Claude Code cloud environment can read the environment variables set on it, and that includes a key placed in one. Those variables continue to work. For a user who wants a key kept out of the session's virtual machine (VM), Anthropic provides a second option alongside environment variables, which is to store the key as a network secret.